# The life of an agent proxy provisioning link

A Claude Code agent proxy profile can hold credentials. When a teammate who lacks the owner role needs to add one, an organization owner generates a *provisioning link*, a one-time link through which the teammate submits a credential into a chosen profile. Each stage of this process appears in the Compliance API activity feed at `GET /v1/compliance/activities`.

**Generation.** Creating the link records `ccr_agent_proxy_provisioning_link_generated`. The activity holds the `link_id` and the `profile_id` (such as `capp_01HX...`) of the profile where the credential will be created.

**Submission.** The teammate's submission creates two things: the credential and a rule that starts out disabled. No traffic uses the credential until an owner enables it. The feed shows `ccr_agent_proxy_provisioning_link_submitted` for the link's lifecycle, and the credential separately emits `ccr_agent_proxy_credential_created`.

**Enabling.** If an owner accepts the credential, the disabled rule is switched to enforce and the credential begins taking traffic. The record is `ccr_agent_proxy_provisioning_link_enabled`, with `rule_id` (such as `apr_01HX...`), `credential_id`, `link_id` and `profile_id`.

**Rejection.** An owner can instead turn the credential down. The credential and its disabled rule are deleted and the link is revoked, all described by `ccr_agent_proxy_provisioning_credential_rejected`. The owner is the actor, and `submitted_by_user_id` (such as `user_01HX...`) identifies the teammate. The activity also lists `credential_id`, `link_id`, `profile_id` and `rule_id`.

**Revocation.** A link that was never filled can be withdrawn by an owner. That produces `ccr_agent_proxy_provisioning_link_revoked`, which carries `link_id` and the `profile_id` of the profile the link targeted.

All five activities carry `link_id`, so one link can be followed from its generation to its outcome.